**Memo to an engineering manager: reading the results of a hill-climb**

Your team is about to run `/claude-api hillclimb` on its Claude-powered search assistant, and you will be shown numbers afterward. These notes cover what to look for.

*What was done.* The command opens a workflow for improving the app in rounds. Every edit lands in the app's codebase. The eval, meaning the scored set of cases, is held fixed so that it serves as the same yardstick from the first run to the last.

*Which number was the target.* Ask this first. A climb may aim to raise the quality score, or it may aim to cut cost or latency. For a cost or latency climb, ask to see quality too, because the reduction is only the goal achieved if quality held.

*Which figure is the result.* Two kinds of improvement may be quoted. One is on cases the developers read while deciding what to fix, and it describes the work in progress. The other compares the final test-set score with the starting test-set score. That difference is the outcome. As an illustration, if the cases the team studied gained twenty points and the test set gained six over its baseline, the climb delivered six.

*Where the evidence is.* Chat updates during the run are deliberately brief, about one per round, giving the score, the next step and a path to open. Short messages do not mean thin records: the detail is kept in `report.html` and `narrative.md`, so request those two files when you want more than the headline.